Anthropic's Zero Trust for AI agents guide recommends a harder version of the tabletop exercise, the rehearsal in which a security team walks through an incident scenario. The standard exercise assumes that one critical CVE (a catalogued vulnerability) with a working exploit hits on a Monday. The guide says to run the version where five hit in the same week. Intake, triage and remediation tracking should scale to match, because a workflow built around a spreadsheet and a weekly meeting will not keep up. Teams are advised to plan for an order-of-magnitude increase in finding volume and rehearse it beforehand.